**Q: The URL for a tunnel certificate starts with the tunnel ID, so I've been passing the tunnel ID first to `certificates.retrieve` in Anthropic's TypeScript SDK. Is that right?**

No. In the beta Tunnels resource, the methods that act on one certificate take the certificate's ID as their first argument, even though the tunnel ID comes earlier in the path.

```ts
const cert = await client.beta.tunnels.certificates.retrieve(certificateID, { ...params });
const archived = await client.beta.tunnels.certificates.archive(certificateID, { ...params });
```

`retrieve` sends GET /v1/tunnels/{tunnel_id}/certificates/{certificate_id}, and `archive` sends POST /v1/tunnels/{tunnel_id}/certificates/{certificate_id}/archive. Each returns a `BetaTunnelCertificate`. The tunnel ID is the first argument for the other two certificate methods, `client.beta.tunnels.certificates.create` and `client.beta.tunnels.certificates.list`.